**Remove, delete or archive? A guide to verbs in the Claude Admin API**

Three different method names take things away in the Claude Admin API, the organization-management API under `/v1/organizations/*`. The right one depends on the resource. The table gives Python SDK accessors relative to `client.beta.organization`, available in releases from August 26, 2026 on.

| Resource | REST path | Accessor | Methods |
| --- | --- | --- | --- |
| Organization members | `/v1/organizations/users` | `.users` | `list`, `update`, `remove` |
| Members of one workspace | `/v1/organizations/workspaces/{id}/members` | `.workspaces.members` | `add`, `list`, `update`, `remove` |
| Invites | `/v1/organizations/invites` | `.invites` | `create`, `list`, `delete` |
| Workspaces | `/v1/organizations/workspaces` | `.workspaces` | `create`, `retrieve`, `list`, `update`, `archive` |
| Service accounts | `/v1/organizations/service_accounts` | `.service_accounts` | `create`, `list`, `archive` |
| Federation rules | `/v1/organizations/federation_rules` | `.federation.rules` | `create`, `list`, `archive` |

People are removed, whether from the organization or from a workspace. An invite is deleted. Workspaces, service accounts and the rules of workload identity federation are archived.

The `ant` CLI keeps these verbs:

- `ant beta:organization:users list|update|remove`
- `ant beta:organization:workspaces:members add|list|update|remove`
- `ant beta:organization:invites create|list|delete`
- `ant beta:organization:workspaces create|list|update|archive`
- `ant beta:organization:service-accounts create|list|archive`
- `ant beta:organization:federation:rules create|list|archive`

Credentials matter for the last two rows. Service accounts and federation rules are OAuth-only, so archiving one, or merely listing them, takes an `org:admin` bearer token rather than an API key. The SDK and CLI read that token from `ANTHROPIC_AUTH_TOKEN`, but they use the API key when `ANTHROPIC_API_KEY` is set as well.